An on-call operations engineer keeps getting paged at night for the same handful of familiar failures, each fixed with steps he knows by heart. He wonders whether software could take on part of that work.

Anthropic's article "How to scale agentic coding across your engineering organization" describes this use under incident response assistance, one of four common applications it lists for agentic coding tools, which handle multi-step tasks rather than only completing code. It says SRE and DevOps teams build agents that help diagnose and address common operational issues, and that routine incidents can often be handled with less manual intervention.

The article limits the claim in two ways. It says "often," not always, and it says human oversight remains important for complex problems. His repeated, familiar pages fit the routine category, while a complex outage still calls for human oversight.